Traffic left in a workspace without 30-day retention, such as the Default Workspace, is the risk to clear up early when a Claude Platform vendor's customers apply to Anthropic for zero data retention (ZDR). Customers still lacking Anthropic's approval would receive ZDR there once access to the covered models turns on. What turns that access on is an admin accepting the **Platform Zero Data Retention terms**, so separating traffic by workspace must be complete beforehand. Only a vendor whose sole model carries a later date from Anthropic may accept without finishing that separation.